**`BetaContentBlockSourceContent` accepts only text and image blocks, right?**

Right. The Claude API's beta Messages reference defines it as a union, meaning a value takes one of the listed forms, and it lists two:

```
BetaContentBlockSourceContent = BetaTextBlockParam or BetaImageBlockParam
```

Each value is therefore either a `BetaTextBlockParam` object or a `BetaImageBlockParam` object. This makes it much narrower than the similarly named `BetaContentBlockParam`, which includes those same two types along with `BetaRequestDocumentBlock` and 21 more. A document block, for instance, is not among the two options of `BetaContentBlockSourceContent`.